`POST /v1/organizations/spend_limits` writes a per-user override, a spend limit that applies to one Claude Enterprise member. This Spend Limits API endpoint does not act on spend limit increase requests, which are members' requests for a higher limit. If the member has a pending request when the override is written, that request is left untouched and remains unresolved. Resolving it together with the override takes `POST /v1/organizations/spend_limit_increase_requests/{id}/approve`.